**`client.beta.sessions.create` with async tools in Python**

`client.beta.sessions.create` is the Python SDK call that starts a Claude Managed Agents (beta) session. Passing `async_tools` alongside the agent and environment IDs enables async tools, so the agent can work while its tool calls run:

```python
session = client.beta.sessions.create(
    agent=agent.id,
    environment_id=environment.id,
    async_tools={"type": "enabled"},
)
```

On the returned object, `session.async_tools.type` reads `enabled`. No session budget is set by this call, and one can't be added to the session later.